**Continue with Claude** is the option that the beta feature sign-up from your connector offers to people who add a connector in Claude. A request to have the connector reviewed can fail at either of two points. After submission, a change to the OAuth app that starts a review cancels the open request, and you request it again when the app's review ends. Before submission, a data setting on the Claude Console organization, such as a customer-managed encryption key, blocks submitting in the Console, and you contact Anthropic support.